A junior developer at a publishing house is scripting a report on who has access to the Claude project that editors call "Spring Catalog". His first draft puts that title into the URL, and a reviewer flags it before it ships.

The Claude Compliance API's List project collaborators endpoint identifies a project by ID. Its one path parameter, `project_id`, is a string holding the project ID exactly as the list endpoint returns it, for example `claude_proj_abc123`. The script should take the ID from the project listing and place it in the path:

```bash
curl https://api.anthropic.com/v1/compliance/apps/projects/claude_proj_abc123/collaborators \
    -H 'anthropic-version: 2026-10-21' \
    -H "Authorization: Bearer $ANTHROPIC_COMPLIANCE_API_KEY"
```

Here `claude_proj_abc123` is only a sample value, which he replaces with the real ID of the catalog project. The response then lists the users, groups and organization-wide grants on that project.